**Adaptive thinking can skip thinking**

Adaptive thinking on Claude Sonnet 5.5 does not promise a thinking block in every response. On an easy request at a lower effort level, the model may skip thinking entirely. Effort is the `output_config` setting for how hard the model thinks. The Claude Cookbook notebook on extended thinking with tool use sets it to `xhigh`, which makes the notebook's small examples reliably produce thinking blocks that can be inspected. Its Anthropic Python SDK requests use these values:

```python
thinking={"type": "adaptive", "display": "summarized"},
output_config={"effort": "xhigh"},
```